`mongodb-query-optimizer` is a skill in the Claude marketplace plugin MongoDB (Self-Managed MCP) that helps with MongoDB query optimization and indexing. Its description sets a condition: use it only when the user asks for optimization or performance. Sample questions given there include "How do I optimize this query?", "How do I index this?" and "Why is this query slow?".